A tool carrying `defer_loading: true` can join a Claude API request partway through a conversation without failing the preserved-thinking prefix check, on one condition: nothing has referenced that tool yet. The prefix check is the API's test that the conversation ahead of a replayed thinking block has not been edited. An entry like this one, still unreferenced, stays out of a report of prefix breaks:

```json
{
  "name": "export_report",
  "description": "Export a report as CSV.",
  "input_schema": {"type": "object"},
  "defer_loading": true
}
```